Someone who wants gift ideas, or a pair of snowproof boots, can enter that search in Claude and receive product recommendations. The plugin that does this is called Shop, and its listing says the products come from sellers as small as local stores and as large as the world's biggest brands. On the Claude marketplace it carries the tagline "All your favorite brands," and its page is claude.com/marketplace/plugins/shop.